**Worked example: Claude Code behind an Amazon Bedrock proxy with OIDC**

An admin's company routes Claude Desktop through its own server. On the **Connection** page of the Enterprise Admin Console, that server's address is the **Bedrock base URL**. Since it isn't one of Amazon Bedrock's own endpoints, it counts as an Amazon Bedrock proxy. **Credential kind** is **Identity provider sign-in (OIDC)**, and the sign-in flow is `broker`. The admin now wants developers to use Claude Code in the terminal through the same server.

**Access.** The organization sign-in only points Claude Code at the connection, so access is a separate job. For a gateway or an OIDC proxy, every developer must be able to sign in to it. Here they will run `/login` in Claude Code, and nobody needs AWS credentials. A connection with in-app Google, Workforce Identity, or Entra ID sign-in would have called for preparing that sign-in, and any other cloud provider connection would have called for cloud credentials per developer.

**Registration.** Developers authenticate through the identity provider, so the admin registers the redirect URI for the terminal.

**The broker flow.** With `broker`, the terminal can't use the proxy until browser sign-in is allowed. The admin completes those steps but holds back the final one, **Turn on both switches**, until the time comes to turn on sign-in from Claude Code.

**The address.** The saved URL turns out to redirect to a second server. Claude Code doesn't follow such a redirect for a model request, so the admin enters the final address.

**Computers and people.** The admin checks the managed settings on developers' computers for a cloud credential or custom request headers, either of which can stop Claude Code from using the connection. Developers are told to expect a prompt that asks them to approve the address before an interactive terminal session uses it.